# `Code Mode (experimental) isn't available`

`Code Mode (experimental) isn't available` is a line that Claude Code prints near the top of a session when it started without Code Mode, the experimental feature in which Claude writes JavaScript to make its tool calls. The reason comes right after those words, on the same line. The `/status` command shows the reason as well. Once you have made the change that the reason calls for, start a new session.